**Must we re-add the connector after moving to split metadata?**

*We've finished editing our OAuth metadata to use tunnel hostnames. I'd hate to make everyone reconnect. Is deleting the Claude Enterprise connector always part of this?*

Only in one case. What happens next depends on the tunneled MCP server's connector:

- **It has Tunnel OAuth configuration on.** An Owner removes it and adds it again with that setting off. Members have to connect again.
- **None exists yet.** An Owner adds one, leaving Tunnel OAuth configuration off.
- **It's any other connector.** Leave it in place and wait 5 minutes, after which Claude reads the metadata again at the next sign-in.

Even without a removal, split metadata changes `issuer`, and members who are already connected might need to connect again.